To find out whether a Claude Code plugin's `hooks.json` configuration file is structured correctly and free of common issues, a developer can pass its path to a validator before deployment. The plugin-dev toolkit supplies one in its hook-development skill under the name `validate-hook-schema.sh`. Its general form is `./validate-hook-schema.sh path/to/hooks.json`, and the documented example runs it from inside a plugin directory:

```bash
cd my-plugin
./validate-hook-schema.sh hooks/hooks.json
```